A Mac user who wants to dictate messages to Claude with quick entry (macOS 14 or later) but keep Caps Lock free can assign a custom keyboard shortcut instead. They can also use Caps Lock for voice input or switch the shortcut off altogether. In Claude Desktop, these choices are under **Settings > Desktop app** (older layout: **Settings > System**, under **This computer**), in the dropdown next to **Voice shortcut**.